Runtime and typing requirements point to particular Anthropic clients for the Claude API. A project on .NET Standard 2.0+ that wants `IChatClient` integration is served by the Anthropic C# SDK. An app deployed on Bun, Deno, Node.js, or in a browser can use the Anthropic TypeScript SDK. Sorbet types and helpers for streaming come with the Anthropic Ruby SDK. Developers who see value objects and builders in their client code may well be using the Anthropic PHP SDK, which is built on both.